Before launch, the team building a tabletop-miniatures painting advisor on Claude Sonnet 5.5 must decide what to do when past content changes under a thinking block. That change fails the prefix check, and on Claude Sonnet 5.5 the request may get a 400 error or none.

Three designs are available:

* **Append-only.** Return assistant turns exactly as received, build `system` and `tools` once per conversation, and put updates in new messages at the end. The code then causes no failures.
* **Always error.** Send `thinking.block_binding.prefix_mismatch_behavior: "error"` on every request, with the beta header `thinking-binding-controls-2026-08-01`. Each failure is a 400 error to catch.
* **Unset.** Catch the 400 error, and also watch for failing thinking that reached Claude without one.

The first two give one result on every request. The third needs both code paths, since catching the error alone misses the silent case.